A marketing operations analyst is writing internal notes on a plugin his team plans to use for search ads. He wants to record which of its tools read from an ad platform and which write to it, for both Google and Bing.

Adspirer Search Ads, listed on the Claude marketplace, splits these into separate tools, with one read tool and one write tool per platform:

```
google_ads_read
google_ads_write
bing_ads_read
bing_ads_write
```

The first pair, `google_ads_read` and `google_ads_write`, is for Google Ads. The second pair, `bing_ads_read` and `bing_ads_write`, is for Microsoft Advertising, which the listing also calls Bing Ads. That second name explains why the Microsoft tools begin with `bing_ads`. Because each name carries both the platform and the kind of access, the analyst can sort all four by name alone.